To see an Express.js server that performs CRC validation and signature verification for Zoom webhooks, open `examples/webhook-server.md`. Downloading recordings through webhooks and the API is shown in `examples/recording-pipeline.md`, and user CRUD, paginated listing and bulk operations in `examples/user-management.md`. The full meeting flow, Create → Update → Start → End → Delete with webhook events, is in `examples/meeting-lifecycle.md`, while GraphQL queries, mutations and cursor pagination are in `examples/graphql-queries.md`. These five files are the complete examples of the `build-zoom-rest-api-app` skill in the partner-built Zoom plugin (anthropics/knowledge-work-plugins).